A quality assurance analyst asks what happens if an AI gives a wrong answer about an insurer's requirement and the mistake slips past reviewers into the product. At Medallion, another check comes later. The company uses Claude Tag, Claude acting as a Slack teammate, to answer engineers' payer-policy questions. Those outputs get checked downstream, because Medallion's systems use the policies to take actions, and those actions are audited and validated on their own. This automated validation is one of three reasons CTO Armaan Sarkar gave for being comfortable with the rollout, according to Anthropic's September 14, 2026 article. The other two were expert review and choosing workstreams free of protected health information (PHI).